**What role did a service account start with?**

Most new service accounts show "admin" or "developer" as their starting role in the organization, but parsing code shouldn't assume only those two, because an unrecognized role is written to the record exactly as given. The Claude API exposes the value through `GET /v1/compliance/activities`. Find the `platform_service_account_created` activity for the account and read its `organization_role` field.